# Attributing Claude usage to a feature without overcounting

To learn how many tokens one product feature consumed, you might collect its Claude API OpenTelemetry traces and add up the numbers. Adding across all spans gives a figure that is too high. The cause is how token usage is recorded: each request carries it on several of its spans, not on just one. Build the per-feature total so that every token contributes a single time, regardless of how many of the request's spans mention it.